A session that has stopped on a permission prompt and a session that is simply ready for another prompt both involve waiting, but the Claude Agent SDK for TypeScript reports them differently. The first, blocked on an answer to a request it sent the host, is `requires_action`. The second is `idle`. A session busy with work is `running`. These three strings are the possible values of `state` on `SDKSessionStateChangedMessage` (subtype `"session_state_changed"`), which is enabled by setting `CLAUDE_CODE_EMIT_SESSION_STATE_EVENTS=1`.